**We run Claude Sonnet 5.5 with thinking type `"between_tools"`, and our harness sometimes edits earlier turns. How should we handle old thinking blocks, and can we spot the affected ones?**

In that mode the Claude API offers no `drop_block` option to discard `thinking` blocks that an edit invalidated, so your client has two choices. Keep the history append-only, adding turns without changing earlier ones, or strip the thinking blocks from the edited turn onward. For detection, send the preserved thinking beta header alone. On a request that gets no error, the response still lists as `thinking_mismatch_allowed` the blocks that failed the prefix check, which is the test that the conversation before a block is unchanged.